An indie puzzle-game team keeps its unreleased sequel in a separate workspace and is about to give a playtest coordinator "look but don't touch" access. On Claude Platform on AWS, looking reaches far. The `Get*` and `List*` IAM wildcards, found in `AnthropicReadOnlyAccess`, `AnthropicInferenceAccess` and `AnthropicLimitedAccess`, open content in every workspace: file contents, skill contents, batch results, session conversation history and memory store contents. The sequel's material would be readable.

Settings and records are visible as well. These include each agent and environment, every user profile in the account, and the organization's usage and cost data. The organization's Activity Feed is readable too if the Compliance API is on. To keep the coordinator to the current game, use a custom policy that lists only the needed actions on that game's workspace ARN.